A bike-share operator runs a self-managed Kubernetes cluster and is writing its signing-key replacement runbook. The draft swaps the old key for the new one in a single step, and support-ticket triage jobs use the cluster's tokens to reach the Claude API.

Workload Identity Federation needs overlap instead. In the `discovery` and `explicit_url` modes, Anthropic caches the JWKS (the published key set), so tokens signed with a brand-new key might fail for up to 1 minute. Revise the runbook:

1. Publish the new key in the JWKS at least 15 minutes before signing tokens with it.
2. Keep the replaced key in the JWKS until the tokens it signed have expired.

Managed identity providers typically do this themselves. Check the rotation policy if you operate the issuer, such as a self-managed Kubernetes cluster, a SPIRE OIDC discovery provider, or an Okta custom authorization server with a configured rotation schedule.